**Our engineers and our other staff use Claude very differently. I thought Claude Enterprise had a single default model for the whole company. Is it all or nothing?**

It isn't. Claude Enterprise offers model access and effort caps per role, so a custom role can have its own default model and its own effort cap, meaning a limit on the effort level that role can use. You set an organization-wide default model, then set different values for any custom role that needs them. Claude Academy's example company, Pluto, did this: it had a mid-range organization default and separately lowered the default model on its Engineering role after a review found the most capable model handling routine pull-request summaries.